The cold-start-interview skill, the setup interview of the ai-governance-legal plugin in Anthropic's claude-for-legal repository, instructs Claude to ask who signs off when a review finds something that needs a more senior person. It gives four examples: a vendor AI agreement with training-on-data or liability issues, an AI use case that doesn't fit the company's use case registry, a regulatory gap that needs a decision, and a call above the user's authority. The user may answer with a name, with a role such as the GC (general counsel) or the Chief Privacy Officer, or with "I decide myself."